Keeping Claude's `navigate` calls on approved hosts, with the beta browser toolset in the TypeScript or Python SDK, takes a function that throws `ToolError` for a refused address and returns nothing for an accepted one. Links that Claude clicks and redirects can still take the browser to other addresses. The function goes to your driver's constructor as `{ urlPolicy }`, or `url_policy=` in Python. Here `isAllowed`, `MyBrowser`, and `backend` are your own code.

```typescript
function urlPolicy(ctx: BetaURLContext, url: string): void {
  if (!isAllowed(url)) {
    throw new ToolError(`blocked: ${url} is not on an allowed host`);
  }
}
const browser = new MyBrowser(backend, { urlPolicy });
```